**Checking something once, later in a Claude Code session**

When a check should happen a single time, skip `/loop`, which is for repeating prompts, and just tell Claude what you want:

```text
in 45 minutes, check whether the integration tests passed
```

Claude turns the request into a cron expression fixed to a particular hour and minute, then tells you when it will fire. The result is a one-time reminder, a single-fire task that removes itself once it has run.